**Q: How long does our customer have to answer a Safety Case, and what if they can't make it in time?**

The response period for a Safety Case under Enterprise Frontier Safeguards (EFS) on Claude Platform is 7 days. If a customer who holds their own Amazon S3 or Google Cloud Storage bucket needs longer, they tell you, the company serving them, and they have to do it before those 7 days run out.

Explain this deadline when you set up their linked workspace. The customer answers a Safety Case with a response file, and you can't submit the answer for them. Anthropic doesn't notify them of a case, so they need alerts for new files in place.